An analyst charts how many repositories each Claude Code access policy can view without editing. Her Python loader crashes with a missing-key error on some records, so she patched it to fill in zero.

The records are `ccr_agent_proxy_profile_updated` activities from the Compliance API feed (`GET /v1/compliance/activities`), covering edits to Claude Code agent proxy profiles. In a `github_access_changes` entry, `read_only_repo_count` is the total number of repositories the profile can read but not write to after the change. It is omitted when there were none before or after the change, and also when the number is not known, so filling in zero can be wrong.

```python
count = change.get("read_only_repo_count")  # None: none, or not known
capped = change.get("read_only_repo_ids_truncated")
```

`read_only_repo_ids_truncated` shows whether `read_only_repo_ids_added` or `read_only_repo_ids_removed` was capped. It is omitted whenever `read_only_repo_count` is.